**Is a prompt rewrite part of migrating from Claude Fable 5 to Claude Fable 5.1? And is Claude Mythos 5.1 a separate exercise?**

Plan for targeted adjustments, not a rewrite. Prompts written for Claude Fable 5 should perform well on Claude Fable 5.1 unchanged. A handful of behaviors do differ, though. For example, Claude Fable 5.1 writes fewer user-facing updates during long tool-calling turns, and effort level names don't map to the same amount of thinking as they did on Claude Fable 5. Run your current prompts first, note what you actually observe, and fix only the symptoms that show up. As for the second question, Anthropic's prompting guidance on these behavioral differences covers Claude Fable 5.1 and Claude Mythos 5.1 together.